**Marking a customer as EFS eligible: the 403 error**

A request that marks a customer records that customer as eligible for Enterprise Frontier Safeguards (EFS) on Claude Platform. If the request returns a 403 error, ask your Anthropic account team. One case is different: when your customers apply to Anthropic directly, your platform doesn't mark customers at all, so the 403 is expected and requires no action.